Claude Cowork's inbox triage use case, in Anthropic's Claude Cowork product guide, starts from a prompt asking it to go through unread Gmail from the last 72 hours. Each thread is categorized as "needs a response today," "can wait a week," "FYI only," or "escalate to [exec]." The user gets back a triage summary plus a file of draft replies to review before sending. The guide states that Claude Cowork will never send email on the user's behalf without explicit confirmation on each send.